**Reading and importing CRM records through Zoom Revenue Accelerator**

To bring CRM records into Zoom Revenue Accelerator in bulk, an integration sends POST to the path for that record type; to read them, it sends GET to the same path. Four types are available: accounts, contacts, deals and leads. For leads, the pair looks like this:

```
GET  /zra/crm/leads
POST /zra/crm/leads
```

According to the Zoom plugin's endpoint reference in anthropics/knowledge-work-plugins, the other three types follow that pattern at `/zra/crm/accounts`, `/zra/crm/contacts` and `/zra/crm/deals`.